The vendor-ai-review skill in Anthropic's claude-for-legal repository has a set response for an agreement that contains no AI-specific terms at all. Claude reports that the vendor is providing an AI-powered service under general service terms, which leaves the customer with "no contractual protection on the highest-risk AI governance items (training, liability, model changes)". The finding is rated 🔴, the skill's Critical rating, for any Elevated or High tier use case.